A startup that plans vending-machine restocking wants a low-cost model to do the legwork with its inventory tools while a top model is on call for the hard choices. The developer's first sketch has two clients and glue code passing transcripts between them.

The advisor tool replaces that glue. It is in beta on the Claude API, Claude Platform on AWS and Claude Models on Google Cloud (Anthropic managed). The executor is the request's `model`. The advisor is declared in `tools` next to your own tools and runs server-side. Anthropic's nudge loop, which reminds an under-calling executor to consult, pairs `claude-haiku-5-5` with `claude-opus-5-6` in the Python SDK:

```python
client = anthropic.Anthropic()

tools = [
    {
        "type": "advisor_20260301",
        "name": "advisor",
        "model": "claude-opus-5-6",
    },
    # ... your other tools
]

response = client.beta.messages.create(
    model="claude-haiku-5-5",
    max_tokens=4096,
    betas=["advisor-tool-2026-03-01"],
    tools=tools,
    messages=messages,
)
```

Send that `betas` value on every call in the loop, not only the first.